The skill `pyvar-portfolio-analytics` is the single item listed under "What's included" for the Pyvar Portfolio Analytics plugin in the Claude marketplace. According to its description, the skill runs pyvar's 50 portfolio-analytics functions, and it does so on the live pyvar.com API. The description names optimisation, Sharpe/Sortino/drawdown, Brinson attribution and Fama-French factor models among them.